An admin checking whether a bulk-granted custom role lets Claude see members' screens and operate allowed apps should look at which Capability access option the role uses. On Claude Enterprise plans, "All generally available" leaves this beta feature out, with one exception: such roles get it if they're left selected at the moment it is turned on. "All capabilities" always contains it. The feature in question is computer use, listed among role capabilities as Computer use (beta), and its rollout to organizations is gradual.